**I like to review what an agent changes in my repo. Does the OneSignal plugin edit files without asking, and where do my keys end up?**

According to its listing in the Claude plugin marketplace, the OneSignal plugin for Claude Code shows every file change as a diff for your approval first. A diff is a line-by-line view of what would be added or removed, so you can read edits such as the OneSignal SDK installation before accepting them. The listing also says that secrets stay in environment variables. That fits the plugin's requirements, which include a OneSignal REST API key set as an environment variable.